The organization-level base URL matters for one feature on Claude Models on Google Cloud (Anthropic managed). A developer either calls that URL directly or installs the latest SDK client, since older clients fail. With either route in place, creating, retrieving, listing and updating all work, whereas deleting is absent from what the docs list for this platform. The feature in question is user profiles.